**Q: Lazy authentication on an MCP server: what triggers the sign-in prompt in the Claude app?**

A `401` error from your server. Lazy authentication is the OAuth-only setup in which people sign in only when a tool needs it, and its setting in the Claude app is **Sign in when needed**. For a store's tool that lists a customer's orders, the sequence is:

1. The customer asks about an order, and Claude calls the tool.
2. The request has no access token, so the MCP server refuses it with a `401` error.
3. The Claude app shows a **Connect** button in the chat, and the customer signs in.
4. Claude calls the tool again, this time with an access token, the temporary secret that identifies the customer.